Why does the trivia-night question writer stop almost immediately? Its developer meant to allow five dollars per quiz and wrote `"5"` as the limit. Changing it to `"5.00"` made the request fail outright.

Both problems come from the unit and format of `max_list_cost.amount` in a Claude Managed Agents session budget, the optional spend ceiling set at session creation. The value counts cents, so `"5"` is five cents, `"50"` is fifty cents and `"500"` is $5. It must be an integer string greater than zero with no leading zeros, and decimal forms such as `"25.00"` are rejected. It is a string rather than a number so that no float rounding is ever applied. The correct value to pass as `budget=` in the Python SDK's `client.beta.sessions.create` is:

```python
budget = {
    "type": "limit",
    "max_list_cost": {"amount": "500", "currency": "USD"},  # $5.00
}
```